Whenever a language-school's lesson-planning agent seems stuck, the deploy script ends its worker process abruptly and starts a new one. A developer browsing the host later spots folders of teacher notes from sessions that finished days ago.

Those folders are working copies of memory stores. In a Claude Managed Agents self-hosted sandbox, Anthropic hosts each store, and the SDK's `EnvironmentWorker` (Python, TypeScript or Go) downloads it to `/mnt/memory/<store-name>/` for the session. Removal is part of teardown: the worker deletes the local copy then. A killed worker never gets that far, so the files remain on your filesystem.

The working copy is the operator's responsibility, so the school should let workers reach teardown where it can and clear leftover directories under `/mnt/memory/` after a forced kill. The hosted store and its version history stay with Anthropic. The `ant` CLI worker doesn't mount memory stores.